A developer at a publishing house runs a helper agent that copyedits manuscripts. One rule matters more than the others: never alter text inside quotation marks. She has been repeating it in capital letters throughout the agent's instructions and would like a dedicated place for it.

The TypeScript Agent SDK has an experimental field for this on `AgentDefinition`, the type that configures a programmatically defined subagent. `criticalSystemReminder_EXPERIMENTAL` is an optional string that adds a critical reminder to the system prompt.

```typescript
const copyeditor: AgentDefinition = {
  description: "Use to copyedit manuscript chapters",
  prompt: "You copyedit prose for grammar and consistency.",
  criticalSystemReminder_EXPERIMENTAL: "Never change text inside quotation marks."
};
```

The required `prompt` field still holds the agent's system prompt, and the reminder is added to it. The field is experimental, and the uppercase `_EXPERIMENTAL` suffix is part of the exact name she has to type.